Over many months, a backend developer has piled up instructions for Claude Code: project notes, a few skills, two custom agents and several commands. Much of that text was written while she was working with older models. She suspects some of the phrasing is out of date, and she has been rereading the files one at a time to guess which parts.

Claude Code has a built-in check for this. Version 2.1.283 (September 25, 2026) added `/doctor prompt-audit`, which audits CLAUDE.md files, skills, agents and commands for prompting patterns written for older models. She types it in a Claude Code session:

```
/doctor prompt-audit
```

The same audit is also available under a second name, `/checkup prompt-audit`. Running `claude --version` tells her whether her installed version is recent enough to have it.